**Q: Design and Slides in Claude Desktop, third-party provider setup. On automatically?**

They aren't. Design and Slides, the beta features that let you ask Claude for a design or a slide deck when Claude Desktop runs through a third-party provider such as Amazon Bedrock or Google Cloud, are off by default. An admin enables them for the organization in two steps. First the admin turns on Artifacts, and after that Design, Slides, or both. An organization can therefore have one of the two features without the other. Anthropic's Claude changelog announced the beta on November 19, 2026, for Claude Desktop version 4.16336.0 or later.